**Two separate `s3:PutObject` statements for the EFS review role. What's the difference between them?**

They differ in prefixes and in one condition. Both come from the review role's policy in the Amazon S3 Terraform for Claude Platform's Enterprise Frontier Safeguards (EFS).

| Statement | Prefixes | `If-None-Match` required |
|---|---|---|
| `ReviewWritesCasesNamingTheKey` | `review-cases/*` | No |
| `ReviewCreatesSummariesAndNotices` | `review-summaries/*`, `review-notices/*` | Yes |

With `If-None-Match`, S3 refuses a write onto a name that is taken. The remaining conditions are shared: each write must ask for SSE-KMS (`aws:kms`) and name the bucket key's ARN, and neither statement applies to source identity `anthropic-efs-review-removal`. The published copy is for review only; the customer runs only the file from the **Connect storage** dialog box.